**Can batched Claude requests consult a stronger model?**

They can. A developer running many multistep tasks as a batch may keep a faster executor model for most of the generation and still give it access to a higher-intelligence model, because the advisor tool (type `advisor_20260301`, beta header `advisor-tool-2026-03-01`) is supported with batch processing. To see what a particular item spent on advice, read that item's `usage.iterations`, since the per-iteration token breakdown is reported separately for every item.